Elise teaches an evening course on applied AI and wants a small, ready-made labeled dataset for a text-sorting exercise. She also needs to tell her students where the tickets came from.

The data in the Claude Cookbook guide "Classification with Claude" (May 19, 2024) fits a single class session. There are two TSV files. `./data/train.tsv` holds 68 labeled training examples, which serve as the pool for retrieval-augmented generation (RAG), the step that fetches similar examples to add to Claude's prompt. `./data/test.tsv` holds another 68 examples, used to evaluate each classification approach. The problem definition, data and labels were synthetically generated by Claude 3 Opus. In Python, pandas loads both files:

```python
import pandas as pd

train_df = pd.read_csv("./data/train.tsv", sep="\t")
test_df = pd.read_csv("./data/test.tsv", sep="\t")
```